**`external_keys.create()` and its three arguments**

`client.organization.external_keys.create()` in the Python SDK registers a customer-managed encryption key (CMEK) with Claude Platform through the Admin API, doing what **Add key** does in the Claude Console. The call passes `display_name`, a friendly name; `geo="us"`; and `provider_config`, a dictionary whose `type` is `"aws"`, `"gcp"`, or `"azure"`. An AWS example:

```python
client = anthropic.Anthropic()

external_key = client.organization.external_keys.create(
    display_name="<friendly-name>",
    geo="us",
    provider_config={"type": "aws", "kms_arn": "<key-arn>"},
)
```

The remaining fields of `provider_config` differ by provider.